Kenji tutors maths privately and keeps his lesson bookings in an old hotmail.com mailbox. His sister works at a company whose staff use Claude on a Team plan. Both wonder which Microsoft login they can link to Claude.

For the Microsoft 365 plugin, which brings SharePoint, OneDrive, Outlook and Teams into Claude, the answer depends on the Claude plan. On Free, Pro, Max and Ultra plans, a user can connect either of two account types. One is a work or school account, with an address in the form you@yourcompany.com. The other is a personal account at outlook.com, hotmail.com or live.com. Team and Enterprise plans support work or school accounts only.

Kenji can therefore connect his hotmail.com address on any of the Free, Pro, Max or Ultra plans. His sister, on Team, can connect her company address but not a personal one.